**Can the old service account serve as a fallback?**

*Plan: select a new operator for our Linked billing app, but keep the previous account running in case the new deploy misbehaves. Works?*

Don't count on it. Linked billing (beta) lets your operator service account bill usage to customers' own Claude organizations. Shortly after you change the operator, requests made as the earlier service account stop billing customers. Requests using customer access tokens that you already hold stop billing as well.

The new operator service account can still bill your linked customers, with one exception. If you turned off operator-only authentication, only customers' own access tokens can bill, so the new account can't bill with its own credential. Check that setting before you switch.